**Two Google Cloud controls that can stop an EFS setup**

Setup of Enterprise Frontier Safeguards (EFS, beta) for Claude Models on Google Cloud (Google managed) can be blocked by restrictions a platform already has in place, so the Anthropic account team should hear about them before work begins. One is domain-restricted sharing. The other is VPC Service Controls, whose perimeter needs to permit the EFS service accounts. To collect those accounts, read the commands for linking a project and for granting key access, or open the Terraform module's `cms-setup/accounts.tf`.